Sixteen tool names can be sorted by prefix. Six start with `get_`: `get_artifact`, `get_deals`, `get_financials`, `get_financings`, `get_monitors` and `get_recent_events`. Three start with `research_`: `research_bio_evidence`, `research_entity` and `research_landscape`. Two start with `search_`: `search_documents` and `search_entities`. The remaining five are `aggregate_records`, `fetch_related`, `list_artifacts`, `match_entity` and `read_document`. Together they make up the tool list shown for the Maven Bio connector in the Claude marketplace.